To decide whether an ERP connector is live, the Claude for Manufacturing plugin applies two conditions: the connector's tools must exist in the session, and they must return. For Oracle NetSuite, the tools in question are those of the NetSuite connector. For Infor M3, the server's own name varies per company, while the tool names are constant across companies. They take the form `M3_<program>_<transaction>`, as in `M3_MNS150MI_GetUserData_CurrentUser`.